Threads of a workflow run in Claude Managed Agents (beta) are archived by the server, without the client doing it. Archiving is one of several ways in which a thread stops accepting input. An unrecoverable error is another, and an advisor thread also stops once its consultation is over. Each case is reported with `session.thread_status_terminated`.